Wen, a data analyst learning to build agents, launches the warmup exercise in Anthropic's agent-sdk-workshop repository without changing anything. The agent seems fully equipped from the first run, and she wonders whether she skipped a setup step, since she expected to begin with something bare.

Nothing was skipped. The starting config of the `00-warmup` breakout has tools, subagents and memory all turned on. For that reason it should feel like Stage 3 of the workshop's guided demo, the stage where those three capabilities were all on for the same company-briefing agent.

Running the untouched config is the first suggested exercise:

```bash
./workshop breakout 00-warmup
```

Wen can treat that run as her baseline. The next exercises take parts away, first `"memory"` from `TOOL_CATEGORIES` and then the contents of `SUBAGENTS`, so she can recognize the earlier stages of the guided demo.